**Q: Registered the Managed Agents MCP stdio server by absolute path, back when it was in claude-cookbooks. Anything to redo after the move?**

You need to register it again from the new location. When the Managed Agents MCP server example moved from anthropics/claude-cookbooks to anthropics/claude-quickstarts, its directory name changed from `cma-mcp` to `mcp-server-typescript`. An absolute path recorded for the old version points into `managed_agents/cma-mcp`, while the code now lives under `managed-agents/mcp-server-typescript` in the quickstarts repository.

This step applies to anyone who registered the stdio server with an absolute path. The stdio transport itself works the same way as it did in the old version, and so do the server's nine tools.